**Progress updates returned as thinking blocks**

Short progress updates that a model writes between tool calls can be returned as thinking blocks while thinking itself is turned off. The beta Models API reference for the Claude platform names this thinking type `between_tools`. A model's capability entry for it reads false in precisely the case where sending the type draws a 400 from that model. A true entry is no guarantee of success, because other causes of rejection remain; one example is choosing an effort level that the model disallows when thinking is off.